**I thought the assertion callback for self-hosted Claude Managed Agents had to use mutual TLS. We don't issue client certificates. Are we stuck?**

No, a client certificate is not the only option. With the `oauth_exchange` credential supplier, which gets short-lived tokens for a model gateway, the server calls your HTTP callback to obtain a signed assertion. The `assertion.auth` setting under `inference.credentials` controls how the server proves its identity to that callback.

A client certificate uses `type: mtls` with a certificate file and a key file:

```yaml
auth: { type: mtls, cert_file: /etc/callback/client.pem, key_file: /etc/callback/client.key }
```

The alternative is a bearer token, which the server reads from the file named in `token_file`:

```yaml
auth: { type: bearer_file, token_file: /etc/callback/token }
```

For your setup, use `bearer_file`.